**Worked example: theming a React MCP App for Claude**

A developer has a React MCP App that renders in Claude, with a registered UI resource and an `App` from `@modelcontextprotocol/ext-apps`, and wants it to match the conversation. The work has two parts: letting the host background show through, then applying the host style variables at runtime.

*Part one* begins in the stylesheet. Either `<html>` or `<body>` would hide the chat if it carried an opaque background, so both become transparent:

```css
html, body { margin: 0; background: transparent; }
```

Next comes the document head. A browser paints its own opaque backdrop (white in light mode, near-black in dark mode) behind an iframe document whose `color-scheme` doesn't match the embedding page. Declaring both schemes removes it and lets the `light-dark()` values in Claude's tokens resolve properly:

```html
<meta name="color-scheme" content="light dark" />
```

On the server, the TypeScript registration asks for a borderless frame and allows the font origin. `widgetHtml` holds the bundled HTML string.

```ts
import { registerAppResource, RESOURCE_MIME_TYPE } from "@modelcontextprotocol/ext-apps/server";

registerAppResource(server, "My Widget", "ui://my-app/widget.html", {}, async () => ({
  contents: [{
    uri: "ui://my-app/widget.html",
    mimeType: RESOURCE_MIME_TYPE,
    text: widgetHtml,
    _meta: { ui: { prefersBorder: false, csp: { resourceDomains: ["https://assets.claude.ai"] } } },
  }],
}));
```

*Part two* takes two hooks. `useApp` builds and connects the `App`, and `useHostStyles` applies Claude's theme, CSS variables and fonts, repeating whenever the `hostcontextchanged` event fires:

```tsx
import { useApp, useHostStyles } from "@modelcontextprotocol/ext-apps/react";

function Widget() {
  const { app } = useApp({
    appInfo: { name: "my-app", version: "1.0.0" },
    capabilities: {},
  });
  useHostStyles(app, app?.getHostContext());
  return <div className="card">…</div>;
}
```